A board game publisher drafts a long rulebook from a Python script and wants a cut-off draft continued once. Resumable Messages (beta on the Claude API) returns a resumption token when a turn pauses. The script reads `stop_details.resumption` for the three pausing stop types, checks for `"available"`, adds any complete blocks, and resends the same request with the token.

```python
import anthropic

client = anthropic.Anthropic()
messages = [{"role": "user", "content": "Write a 20,000-word board game rulebook."}]

with client.beta.messages.stream(
    model="claude-opus-5-6",
    max_tokens=32768,
    messages=messages,
    resumption={"type": "enabled"},
    betas=["resumption-2026-10-08"],
) as stream:
    paused = stream.get_final_message()

resumption = None
if details := paused.stop_details:
    match details.type:
        case "max_tokens" | "server_timeout" | "pause_turn":
            resumption = details.resumption

if resumption and resumption.type == "available":
    if paused.content:
        messages.append({"role": "assistant", "content": paused.content})

    with client.beta.messages.stream(
        model="claude-opus-5-6",
        max_tokens=32768,
        messages=messages,
        resumption={"type": "enabled", "token": resumption.token},
        betas=["resumption-2026-10-08"],
    ) as stream:
        resumed = stream.get_final_message()
```

The `if paused.content` check leaves `messages` unchanged when no block is complete.